Backing up a table has to finish before a column is dropped, yet a database-maintenance assistant can receive both requests in one Claude reply. Its developer asks whether calls that arrive together must also run together.

They don't. With parallel tool use in the Messages API, execution order is the developer's choice. For tools with ordering dependencies, running the batch sequentially and stopping at the first failure is a valid strategy. Every call that was skipped still needs a `tool_result` with `is_error: true`, sent in the same user message as the other results:

```json
{
  "type": "tool_result",
  "tool_use_id": "toolu_02",
  "is_error": true,
  "content": "Not executed: the preceding backup call failed."
}
```

For custom tools like these the strategy is optional. For the computer use tool and the browser use tool it is required: their batched calls run in the order they appear, and each tool defines the exact text to return for skipped calls.